**Q: I start my plugin's local MCP server with `npm run`, like any Node project. Why does the Claude plugin directory report that the command wasn't read?**

`npm run` is a package-manager script, and starting a local MCP server through one, or through a shell, holds the plugin for a reviewer with the finding **MCP server command wasn’t read**. The directory expects the server to start by running a file inside the plugin with plain arguments:

```bash
node ${CLAUDE_PLUGIN_ROOT}/server.js
```

`${CLAUDE_PLUGIN_ROOT}` is the variable that Claude Code sets to the plugin's installation directory. Look at which file your npm script launches and run that file directly in the server's `command` and `args`. It has to be inside the plugin folder, since people who install the plugin get only that folder.